**I assumed "How We Claude Code" was just a list of prompting tips. Is that what it covers?**

It is a walkthrough of an AI-assisted product workflow in three phases. The Code with Claude workshop *How We Claude Code*, in `how-we-claude-code/` of anthropics/cwc-workshops, first goes from an interview to a spec. The second phase produces four divergent design explorations as static HTML. The third is a Vite + React app whose components emit a machine-readable DOM contract, which lets an agent, or a CI (continuous integration) system, verify those components at runtime.